A teacher who wants AI-generated material to sound like their own and to hold the same level of rigor can give the AI earlier work to draw on. Unit plans, rubrics or strong examples all help the AI match voice and rigor. The advice appears as "Upload past materials," a key takeaway in the lesson "Creating high quality AI outputs in your teaching practice" from Claude Academy's "AI Fluency for K-12 Educators" course.